**A bad end-customer ID can fail late in batch processing**

On a regular Claude API request, an unrecognized user profile ID (the `uprof_` value naming an end customer) is rejected with a `400`. In batch processing, the same mistake can stay hidden until the results arrive, with every request marked `errored` and carrying an `invalid_request_error`. The reason is that creating a message batch checks nothing beyond the ID's format, so a well-formed but invalid ID gets through. This format-only check applies when the workspace has no user profile attached.